A travel app developer has installed the Swift package for Claude and wants the shortest path to one printed answer, a draft itinerary, before designing any screens.

In Claude for Foundation Models (beta, for the OS 27 betas and Xcode 27), everything begins with `ClaudeLanguageModel`, the package's entry point. It goes into `LanguageModelSession`, Apple's Foundation Models session type, which is then used as with any other provider:

```swift
import FoundationModels
import ClaudeForFoundationModels

let model = ClaudeLanguageModel(
  name: .sonnet5,
  auth: .apiKey(ProcessInfo.processInfo.environment["ANTHROPIC_API_KEY"] ?? "")
)

let session = LanguageModelSession(model: model)
let response = try await session.respond(to: "Plan a 4-day trip to Buenos Aires.")
print(response.content)
```

The `name` argument selects the model through a `ClaudeModel` constant. The `auth` argument here reads a development key from the `ANTHROPIC_API_KEY` environment variable. Calling `respond(to:)` sends the prompt, and the answer is read from `response.content`.